**Which environment variables do I need to set up for the Linux transcription bot example in the Zoom plugin?**

The Linux transcription bot guide in the partner-built Zoom plugin (GitHub repository anthropics/knowledge-work-plugins) keeps its settings in a `.env` file with eight variables in four groups: Zoom SDK credentials, meeting information, the transcription service key, and the bot's own configuration. The transcription service in the example is AssemblyAI.

```bash
# Zoom SDK Credentials
ZOOM_CLIENT_ID=your_client_id
ZOOM_CLIENT_SECRET=your_client_secret

# Meeting Info
ZOOM_MEETING_NUMBER=1234567890
ZOOM_MEETING_PASSWORD=abc123

# Transcription Service
ASSEMBLYAI_API_KEY=your_api_key

# Bot Config
BOT_NAME="Transcription Bot"
BOT_JOIN_RETRY_ATTEMPTS=5
BOT_JOIN_RETRY_INTERVAL_MS=60000
```

The values shown for the credentials, the meeting and the API key are placeholders to replace with your own. The last three variables set the bot's name, the number of join attempts, and the wait between attempts in milliseconds.